**Claude's edge limit, shown on a panorama**

The edge limit is the longest that either side of an image may be when Claude processes it: 1,568 px for standard-resolution-tier models and 2,576 px for high-resolution-tier models. It determines the final size only when an image is elongated, as with panoramas and tall phone screenshots. A 4000×500 panorama, for example, becomes 1568×196 on the standard tier and 2576×322 on the high-resolution tier. For nearly all other photos and screenshots, the separate visual token limit sets the size.